**What exactly is Fountain, and how is it connected to Anthropic?**

Fountain is a frontline workforce management platform, meaning software that companies use to hire and manage frontline staff in fields such as retail, logistics, hospitality and healthcare. Anthropic profiles it in a customer case study for the Claude Platform, where it is listed as a small company in the recruiting industry, based in North America. According to that case study, Fountain partnered with Anthropic to co-create an AI-native Frontline Operating System, which the case study describes as an industry first.